**Q: I thought the newest patch of my Anthropic SDK would default to the newest Claude API version automatically. I need `2026-10-21`. Isn't a patch update enough?**

A patch or minor update doesn't change the default. Each major version of an Anthropic client SDK sends one API version by default, so releases within the same major version share that default. The way to move to a new API version, such as `2026-10-21`, is to upgrade to a new major version of the SDK. The rule holds for all of the client SDKs: Python, TypeScript, C#, Go, Java, PHP, Ruby, and Rust (in beta). Plan the API version change as a major SDK upgrade in your dependencies.